A furniture retailer's developer stores a secret for the supplier catalog and is refused over a "network rule." She inspects the customer-service configuration she's working in and finds nothing there that blocks the supplier.

She is adding a credential to a Bundle with the Claude Tag API, a beta for Claude Enterprise organizations only. The refusal is `credential_host_restricted`, status `400`:

```text
{allowed_hosts or auth.token_endpoint}: a network rule of the organization blocks requests to a host, or holds them for approval
```

"Network rule" is the message's name for a domain entry, a Bundle entry that allows or blocks hosts. The offending entry needn't be in her Bundle. It can sit in any Bundle, including one attached somewhere else, and it counts even when it blocks just some methods or paths. The affected host may be one of the credential's hosts or its token endpoint, so she should check both.